One deprecated Claude model has no published retirement date yet. It still works, though Anthropic stopped recommending it on June 9, 2026, and the day on which requests to it will begin to fail remains to be announced. Workloads on it are better moved to an active model, since deprecated models are likely to be less reliable. On Anthropic-operated platforms, including the Claude API, that model is `claude-mythos-preview`.